**`create()` in Python, `parse()` in TypeScript**

`client.messages.create()` and `client.messages.parse()` are the methods used for raw-schema Claude structured outputs (a response that follows a plain JSON schema) in the Python and TypeScript patterns respectively. The Python call leaves the JSON in a text block for `json.loads()`:

```python
text = next(block.text for block in response.content if block.type == "text")
contact = json.loads(text)
```

The TypeScript call sets `output_config: { format: jsonSchemaOutputFormat(schema) }` and delivers a parsed value:

```typescript
console.log(response.parsed_output);
```